Lawstronaut, a Claude marketplace plugin for legal data, makes three claims about the data it delivers through its Model Context Protocol server. Its listing says the data is continuously updated and "stays up to date as the law changes." It describes the jurisdictional coverage as comprehensive. It also says that "every result is traceable back to its official source." These are statements from Lawstronaut's own listing.